Someone who opens a second personal Claude account and hopes to carry their old chat history into it has no supported path, because migration of data between personal accounts isn't something Anthropic supports. Running a data export on the first account doesn't change that: no personal Claude account can import the exported data.